Claude Opus is credited by Anthropic with finding 500+ high-severity vulnerabilities. According to Anthropic's cybersecurity solutions page, these flaws had survived decades of scrutiny and automated analysis before Claude Opus found them. The page shows the statistic under the label "Claude Opus," without a version number attached to the figure, in the part of the page that presents Opus as a model for cyber defense.